Teams that ran a prior model at `xhigh` may assume that the same level is needed to match those results after moving to Claude Fable 5. Frequently it is not: Claude Fable 5 performs well with less effort and often surpasses the `xhigh` performance of earlier models. That makes the lower effort settings worth considering, with `medium` or `low` suited to routine work.